`POST /meetings/{meetingId}/rtms` is the Zoom REST API call that starts Real-Time Media Streams (RTMS) for a meeting in the first step of the RTMS bot flow, as given by the partner-built Zoom plugin in Anthropic's knowledge-work-plugins repository.

```
POST /meetings/{meetingId}/rtms
```

The call is optional. RTMS can instead be started manually from the Zoom client, and the bot then continues with the next step of the flow, waiting for the `meeting.rtms_started` webhook.